**Should the IAM policy's `Resource` name Anthropic somewhere?**

*Writing the policy so my Lambda function can fetch STS identity tokens for the Claude API. I expected to put an Anthropic URL or ARN in `Resource`, and maybe grant `sts:*`.*

Neither is called for. The policy for Workload Identity Federation allows a single action, `sts:GetWebIdentityToken`, with `Resource` set to `"*"`:

```json
{
  "Version": "2012-10-17",
  "Statement": [
    {
      "Effect": "Allow",
      "Action": ["sts:GetWebIdentityToken"],
      "Resource": "*"
    }
  ]
}
```

Attach it to the IAM role your Lambda function runs as. The same policy goes on the role of an EC2 instance or ECS task. The Anthropic URL, `https://api.anthropic.com`, appears elsewhere: as the audience you pass when calling `GetWebIdentityToken`. The account also needs outbound web identity federation enabled, or the call fails.